**Decision guide: which part of the Sent connector for Claude fits the task**

Sent appears in the Claude marketplace on claude.com as a connector for sending and managing customer messages across SMS, WhatsApp and RCS. Its listing presents it for building and managing production messaging agents and workflows, including notifications, reminders, alerts and one-time passcodes (OTP). This guide matches preparation tasks to its features.

**If you need to find a message template,** have Claude search by name, status or category. The template tools are `templates.list`, `templates.get`, `templates.get_by_name` and `templates.delete`.

**If you need a template's variables,** retrieve the template by ID or by name, which provides its variables as well.

**If templates are no longer used,** the connector can delete them.

**If you are unsure what an SMS sender requires,** turn to the compliance features. Requirements are checked by country and by number type: 10DLC, toll-free, short code, local, mobile or alphanumeric sender ID. The tool list names `compliance.requirements`.

**If you want the required fields laid out,** ask for a setup plan, which corresponds to `compliance.setup_plan`.

**If the question is whether a channel is ready,** check the Sender Profile, one of your organization's profiles in Sent. According to the listing, the connector checks channel readiness per profile and can create, list, view, update and delete profiles. Listed tools include `sender_profiles.list` and `sender_profiles.get`. Creating a profile can claim a phone number and incur registration fees, and deleting one can disconnect WhatsApp and release its numbers.

**If documents are required,** submit them in the Sent dashboard.